**How `run_task()` records replies and runs tools**

The Python `run_task()` loop in the Claude Cookbook's Claude API latency guide appends each assistant reply's full `m.content`, thinking blocks included, to the history. It runs one turn's tool calls side by side in a `ThreadPoolExecutor(max_workers=8)`. The results become `tool_result` blocks, each with its `tool_use_id`, sent in one user message in call order. `desk_agent` is the notebook's helper module.

```python
history.append({"role": "assistant", "content": m.content})
uses = [b for b in m.content if b.type == "tool_use"]
with ThreadPoolExecutor(max_workers=8) as pool:
    results = list(
        pool.map(
            lambda b: desk_agent.call_tool(task, b.name, b.input, big_pages=big_pages), uses
        )
    )
```